A patent search product runs on the Claude API under a legacy zero data retention (Legacy ZDR) arrangement. Its developers want to try Claude Fable 5.1 and Claude Opus 5.6, and they assume the existing arrangement extends to both.

It may not. Both are Covered Models, which require 30-day data retention unless the organization qualifies to use them with zero data retention. Under Legacy ZDR, the rule depends on the model:

* Claude Fable 5.2, 5.1 and 5 and Claude Mythos 5.2, 5.1 and 5 are not available unless expressly authorized by Anthropic.
* Claude Opus 5.6 depends on eligibility. Not every Legacy ZDR organization is eligible, so the team has to check.

Without that authorization or eligibility, the team can meet the retention requirement by enabling 30-day retention for one workspace. Its other workspaces keep Legacy ZDR.